**I'm building a Claude assistant just for architects. I assumed that targeting one profession makes it "non-promptable." Is that right?**

No, serving a single profession isn't enough. Promptable and non-promptable are the two classifications that Claude Platform applies to offerings built on Claude, and they depend on what end customers can do. A general-purpose assistant, where end customers can ask anything and receive Claude's answers as written, is a promptable offering. That holds even when the assistant is built for one profession.

So if your architects can type any question and see Claude's reply as written, your product is promptable. An assistant for one field is non-promptable only if it answers solely from sources you control, checks each reply against those sources, and declines everything else.